Whenever a district changes its bell times, a C# service at a school-bus routing vendor should start an agent on new route sheets. The developer has seen Python samples that open a session and then send the goal separately, and asks whether both steps are mandatory.

Claude Managed Agents (beta) accepts either order of work for an outcome, which is a goal plus a grading rubric that the agent iterates toward. The two-step path creates the session, then delivers a `user.define_outcome` event, in Python through `client.beta.sessions.events.send`. The one-step path places a single `user.define_outcome` event in the session create request, which creates the session and starts the work in one call.

The field's name depends on the SDK:

| SDK | Field |
|---|---|
| C#, Go | `InitialEvents` |
| Java, PHP | `initialEvents` |
| Python | `initial_events` |

The routing service knows its goal up front, so `InitialEvents` suits it.